The Etherscan connector lets Claude examine the activity of any address on the EVM chains it supports. Claude can look up the address's native coin balance and its history of ERC-20, ERC-721 and ERC-1155 token transfers. It can also retrieve transaction history of three kinds: normal, internal and token-transfer. The wallet-related tools include `get_native_balance`, `get_token_transfers`, `get_transactions` and `get_internal_transactions`.